The cold-start-interview skill in Anthropic's commercial-legal plugin (anthropics/claude-for-legal) has a migration step for the team practice profile. It applies when a populated CLAUDE.md, one with no `[PLACEHOLDER]` markers, exists at `~/.claude/plugins/cache/claude-for-legal/commercial-legal/*/CLAUDE.md` but not at the config path, `~/.claude/plugins/config/claude-for-legal/commercial-legal/CLAUDE.md`. In that case the skill tells Claude to copy the file to the config path and show the user what was migrated.